**I was skimming the Common Room connector for Claude and thought I saw tools for sequences, workflows and analytics in there. Did I remember that correctly, and what are they called?**

You remembered correctly. Among the 14 tools in Common Room's Claude marketplace listing are `commonroom_enroll_in_sequence`, `commonroom_list_workflows` and `commonroom_query_analytics`. You may also have noticed four others, whose names mention action destinations, message drafts, pushing contacts and action logs. The exact names of all seven are:

```
commonroom_list_action_destinations
commonroom_get_message_drafts
commonroom_enroll_in_sequence
commonroom_push_contacts
commonroom_list_action_logs
commonroom_list_workflows
commonroom_query_analytics
```

Like the rest of the connector's tools, each one starts with the prefix `commonroom_`.